Claude in Chrome was still a limited pilot in August 2025, when Anthropic described what it wanted to do before making the browser extension more widely available. The company said it wanted to expand the universe of attacks it was thinking about and learn how to get prompt injection success rates much closer to zero. Prompt injection is the hiding of malicious instructions in websites, emails or documents to trick an AI.